**Looking for an identity provider attestation in a Claude Code session token**

If your service hopes to see the upstream identity provider vouch for the person who created a Claude Code session, plan on not finding that attestation. In self-hosted environments, a public beta for Team and Enterprise plans, the session JWT in `CLAUDE_CODE_SESSION_ACCESS_TOKEN` only reserves a place for it, and verifiers should assume the place is empty. Identify the creator through `act.sub` instead. The reserved field, which no verification logic should rely on, is named `act.attested_by`.